**Which desktop calls change nothing?**

Looking at the display, enlarging a region, reading the pointer position and pausing all leave the desktop as it was. In the beta computer toolset of Claude's Python and TypeScript SDKs, these are `screenshot`, `zoom`, `cursor_position` and `wait`. Approve just those four and prompt for the rest, and a tool that you implement next month gets a prompt too, which an ask-first list wouldn't give it. A `confirm` approval function built this way fails closed. `askUser()` is yours.

```typescript
import type { BetaComputerConfirmContext } from "@anthropic-ai/sdk/helpers/beta/toolsets";

const NO_EFFECT = new Set(["screenshot", "zoom", "cursor_position", "wait"]);

async function confirm(ctx: BetaComputerConfirmContext): Promise<boolean> {
  if (NO_EFFECT.has(ctx.member)) return true;
  return askUser(`Allow the "${ctx.member}" tool?`);
}
```